# Data Subject Requests in the `/legal-response` Skill

Anthropic's Legal Productivity Plugin, published in the GitHub repository anthropics/knowledge-work-plugins, includes a skill called `/legal-response` that drafts replies to common legal inquiries from templates. One of its categories is the data subject request (DSR), a request concerning a person's own personal data. The skill assists with legal workflows but does not provide legal advice, and it says that qualified legal professionals should review generated responses before they are sent.

Before drafting, in Step 4 of the workflow, Claude is told to ask the user for five things. These are the requester's name and contact information, the type of request (access, deletion, correction, portability or opt-out), the data involved, the applicable regulation (GDPR, CCPA, CPRA or another) and the response deadline.

A DSR reply falls into one of six sub-categories. Two of them are an acknowledgment of receipt and an identity verification request. A fulfillment response covers access, deletion or correction. The remaining three are a partial denial with explanation, a full denial with explanation and an extension notification.

The skill lists five key elements for a DSR template: a reference to the applicable regulation (GDPR, CCPA and so on), a specific timeline for response, identity verification requirements, the rights of the data subject and contact information for follow-up. The statement of rights includes the right to complain to a supervisory authority.

Several of these elements depend on jurisdiction, which the skill handles with four adjustments. Claude is told to verify that the cited regulations are correct for the requester's jurisdiction, to adjust timelines to match applicable law, to include rights information specific to that jurisdiction, and to use legal terminology appropriate there.